The "complexity filter" is an output rule in the nda-review skill of Anthropic's commercial-legal plugin. If addressing an issue would require drafting new language, restructuring a clause or inserting substantive new provisions, Claude is told not to attempt it and to write "Section [X] — route to Legal for review." instead. The Executive Summary of the triage output then holds only simple, mechanical actions: strike, delete, or replace a word or phrase.